Lucía builds mobile apps with Claude Code through Amazon Bedrock. She wants to decide for herself which model reviews the commands Claude runs without asking her, and all she has is her provider's own model identifiers.

Claude Code's auto mode uses a classifier model for that review, Claude Sonnet 5 by default. With Claude Code v2.1.302 or later, she can set the `CLAUDE_CODE_AUTO_MODE_MODEL` environment variable to a full model ID, and the classifier runs on that model. A cloud provider's own full model IDs work too, so her Bedrock ID is a valid form.

Her choice has limits. Claude Code doesn't accept Claude Opus 5 or later, or Sonnet 5.5 or later, as the classifier. If her provider can't serve the model, checks fail and Claude Code denies each action it checks. When `/status` shows `Auto mode server` as `Enabled`, the server reviews actions instead.